**I'm about to change our Enterprise org's default Claude model. Does that only touch chat? What happens to the model people already have selected?**

It reaches well beyond chat. Once you set or change the default model, it replaces whichever model is currently selected in each member's model picker. From then on, new conversations start on your chosen model in chat, Cowork, Claude Code, Claude for Office, Claude Design, and Claude Science.

One exception to plan for: not every model is available in every product. Where a product doesn't offer the model you chose, that product uses Anthropic's recommendation as its default instead.